**How to Set Up a First AI Agent Pilot at a Financial Institution**

These steps follow the pilot advice in Anthropic's financial services guide to building autonomous AI agents, which treats the pilot as Phase 1 of deploying Claude-powered agents on AWS.

1. **Choose the problem.** Look for something painful but contained. The guide says equity research support and tier-1 customer inquiries work well. Stay away, at first, from anything touching core trading systems.

2. **Place it in a risk category.** The guide ties implementation time to risk. A low-risk internal agent, such as a research assistant or back-office automation, takes 4-5 months. A medium-risk customer-facing agent, such as a service chatbot or account opening, takes 6-9 months. A high-risk trading or advisory agent, such as portfolio management or trade execution, takes 9-12 months.

3. **Recruit champions.** Partner with 2-3 senior users who will champion the project. According to the guide, "Their feedback and credibility matter more than perfect technology."

4. **Write down what success means.** Metrics should be both measurable and achievable. The guide offers three as examples: 85% accuracy on defined tasks, 50% time savings, and positive user feedback.

Steps 1 and 2 are best read together. A research assistant is listed among the guide's low-risk internal examples and a service chatbot among its medium-risk customer-facing ones, so the two kinds of project come with different planning horizons. Trade execution sits in the longest category.